Ibrahim spent a weekend writing detailed guides and a sample script for his Claude Code plugin skill and placed them in subfolders. His main file never names them, and he assumed that was fine.

It is not, according to plugin-dev's skill-development skill: when SKILL.md makes no mention of references/ or examples/, Claude doesn't know those resources exist. The remedy is an "Additional Resources" section in SKILL.md that lists each file by path with a brief note on its contents:

```markdown
## Additional Resources

### Reference Files
- **`references/patterns.md`** - Detailed patterns
- **`references/advanced.md`** - Advanced techniques

### Examples
- **`examples/script.sh`** - Working example
```

With the section in place, Claude knows where to find additional information. Ibrahim adds one line per file he wrote, using his real paths and a few words describing each.